A hobbyist named Ingrid built a Claude Code plugin with a configurable upper limit. One user left that line out of their settings file, and her comparison ran against nothing. When a field is missing from the frontmatter of a `.claude/plugin-name.local.md` file, the variable extracted from it is empty. The plugin-settings reference in the plugin-dev toolkit lists having no default values as an anti-pattern and shows a numeric test that fails if the field is missing:

```bash
# BAD: Fails if field missing
if [[ $MAX -gt 100 ]]; then
  # MAX might be empty!
fi
```

Its recommendation is to supply a default before the value is used:

```bash
# GOOD: Provide default
MAX=${MAX:-10}
```

With that line, `MAX` keeps the user's value when one exists and becomes 10 otherwise.